A site reliability engineer, Oluwaseun, is tracing where usage data goes for staff who work in Claude Desktop connected to a Claude apps gateway. Terminal users' data passes through the gateway, yet data from Desktop users shows up directly at another collector.

The two kinds of session behave differently. Claude Code CLI sessions signed in through `/login` send OTLP/HTTP exports to the gateway unless a policy names a collector as the endpoint. In the embedded Claude Code sessions that Claude Desktop launches, the CLI sends its exports to the configured `OTEL_EXPORTER_OTLP_ENDPOINT`.

The gateway session token is attached to those embedded-session exports only when that endpoint points at the gateway itself. If Oluwaseun's endpoint is a separate collector, the exports arrive there without the token. To send Desktop sessions' exports to the gateway, he points `OTEL_EXPORTER_OTLP_ENDPOINT` at it.